Ramp shows the cash-flow-snapshot skill in Anthropic's small-business plugin the spend that hasn't landed in the books. The skill calls card spend that has been made but not yet coded the most common reason a cash forecast is quietly wrong. Claude is told to pull outstanding card transactions and unsubmitted expenses from Ramp, add them as a known outflow even without a ledger entry, and say what was added and where it came from. The skill's example wording is:

```
Outflows include USD 4,180 in card spend from Ramp that hasn't hit QuickBooks
yet. Without it this forecast would be about USD 4k optimistic.
```